**Q: We just moved to Claude Models on Google Cloud (Anthropic managed). Can I keep creating workspaces and attaching our encryption keys from a script with an Admin API key?**

No, do those tasks in the Claude Console. Claude Models on Google Cloud (Anthropic managed) doesn't offer most of the Admin API endpoints, and Admin API keys aren't accepted there at all. The Console is where you manage workspaces, and it is also where you register, verify and attach CMEK keys (customer-managed encryption keys). What you can still script is usage and cost reporting: the beta usage and cost analytics endpoints and the legacy usage report are available, called with Google Cloud credentials.